The `compaction` parameter is a top-level request parameter on the Claude API that triggers on-demand compaction, a feature Anthropic announced in beta for select models on September 14, 2026. When an application sends the parameter, the API returns a signed compaction block. That block summarizes the messages the application sent.